**Fast, local tasks on Apple devices**

Summarizing text or extracting information are the kinds of quick, local jobs that an app on an Apple platform can give to Apple's on-device models. Developers reach those models from Swift through Apple's Foundation Models framework. Anthropic described this use in its June 8, 2026 post introducing a Swift package that lets the same framework call Claude as well.